**Questions and answers about the MCP File Uploads Working Group**

*The name says uploads. Does this Model Context Protocol (MCP) group handle downloads too?*
Yes, as a secondary goal. It covers how an MCP tool returns a file when that file is too big for a JSON-RPC message or when fetching it needs authorization. Work on uploads has priority over this.

*Was that always the case?*
No. The initial charter was dated 2026-04-23, and file downloads were added to the scope, as a secondary item, on 2026-10-21.

*My server only sends small files to the client. Should I wait for this group?*
There is no reason to wait. Delivery of small files from server to client is out of the group's scope precisely because MCP Resources and `BlobResourceContents` handle it already.

*I build an embedded UI with MCP Apps and it has its own file picker. Is that case considered?*
It is. Embedded app UIs may surface their own pickers, so the File Uploads group coordinates with the MCP Apps Working Group. The file input descriptor, which is the declaration that marks an input as a file, should have a format that can be reused in that context.

*Who runs the group, and where does it meet?*
The lead is Den Delimarsky, who works at Anthropic. A working session takes place biweekly, lasts 30 minutes, and is used for technical discussion and for reviewing proposals. On Discord, the group's channel is `#file-uploads-wg`.